**Longest single response Claude Opus 4.6 can write?**

That depends on which API carries the request. With the synchronous Messages API, Claude Opus 4.6 tops out at 128K output tokens. With the Message Batches API, the ceiling can go up to 300K output tokens, but that higher limit is a beta feature and you have to opt in with this beta header:

```
output-300k-2026-03-24
```

Two conditions therefore apply to the 300K figure: the request goes through the Message Batches API, and it includes the header. If you need a synchronous response, plan around 128K tokens.